If you moved a connected folder on macOS 14 or later and no question came up, check whether the Claude Desktop window was minimized or a different folder prompt was already on screen. Either condition stops the question from showing. The opportunity isn't lost: once a minute or more has gone by, Claude's next need for the folder leads to a fresh attempt to show the renamed-folder prompt.